A change manager planning an AI rollout assumes she will have to design every use case herself and push each one out to staff. She looks for evidence on whether employees take the initiative. At the venture firm Airtree they did. When Anthropic asked what had been surprising about how people picked up Claude Cowork, Partner Jackie Vullinghs answered: "The team self-organizes around building new Skills and workflows, rather than waiting to be shown what's possible." Skills are what Airtree staff create to automate routine tasks. Vullinghs gave examples: the Head of People created a detailed prompt to help staff write self-reviews, and the Head of Marketing and Comms turned a dense media briefing document into an interactive quiz app for spokesperson interview preparation.